The head of a customer support team sees good survey scores for her voice bot but suspects those scores miss whether callers end up better off. Hume AI, the company behind the Claude-powered EVI voice platform, takes up this question. According to Anthropic's case study on Hume AI, the company encourages its customers to look beyond traditional metrics and to measure impact through the lens of user wellbeing. What gets tracked is customer satisfaction and, in addition, how interactions affect users' overall experience over time. The approach fits Hume's founding aim, which the case study describes as building AI systems optimized for human wellbeing.